**Preparing a coordinator for both small and very large jobs**

A research coordinator on Claude Managed Agents (beta) may face five sources one day and several hundred documents the next. Its roster, the list of subagents it can delegate to, is the weaker tool for the second job. The agent should therefore be able to start a workflow run, and its `system` prompt needs a sentence telling it when. The feature is dynamic workflows. One exception exists: an agent delegating a single question's reading to copies of itself keeps workflows disabled unless that question spans hundreds of documents.